**Protocol errors for MCP tools**

Protocol errors are one of two error reporting mechanisms for tools in the Model Context Protocol (MCP), specification version 2026-07-28, alongside tool execution errors. They indicate issues with the request structure itself, which models are less likely to be able to fix: an unknown tool, a malformed request that fails to satisfy the CallToolRequest schema, or a server error. A server returns them as standard JSON-RPC errors:

```json
{
  "jsonrpc": "2.0",
  "id": 3,
  "error": {
    "code": -32602,
    "message": "Unknown tool: invalid_tool_name"
  }
}
```